**New to Claude Code. Where do I change its colors, and what do I get if I never choose?**

Run `/config` and look for **Theme**, or set the `theme` key yourself in a user, project, local, or managed settings file:

```json
{
  "theme": "light-daltonized"
}
```

The default depends on how far along you are. Before you complete first-run setup it is `"auto"`, which matches your terminal's light or dark background. First-run setup saves whichever theme you pick there. Once setup is behind you, Claude Code uses `"dark"` if no value is set. A theme that an older version stored in `~/.claude.json` also counts, and it applies when none of the settings files set the key.